**Found stray `.py` files after my Claude agent finished a task. Is that a malfunction?**

Probably not. Current Claude models, including Claude 4.6 and later models and Claude Haiku 4.5, might create new files for testing and iteration, particularly when working with code. Python scripts are the typical case. They serve as a temporary scratchpad before Claude saves its final output, and working this way can improve results in agentic coding. If your concern is the clutter left afterward, ask for a cleanup at the end of the task:

```text
If you create any temporary new files, scripts, or helper files for iteration, clean up
these files by removing them at the end of the task.
```

With that instruction Claude can still use scratch files while working and is told to delete them when done.